**Limiting outbound hosts for chats, tasks and Code's sandbox**

To control which hosts chats, tasks and Code's sandbox can contact in Claude Desktop on 3P (third-party deployments), an administrator supplies a list of host objects. Nothing is reachable when the list is empty, which is usually also the result when no list is set. The list has gaps: it leaves out MCP servers, models, web search and EDR, and it does not stop a plugin's command-line tools from reaching the plugin's own listed hosts. Introduced in 1.2581.0, the key goes by `coworkEgressAllowedHosts` before 19.28495.0. Later versions accept that name and `allowedEgressHosts`.